**Briefing for admins: cross-team reporting with Common Room's manager-report skill**

*What it is.* The manager-report skill ships in the partner-built Common Room plugin within Anthropic's knowledge-work-plugins repository. Its main audience is sales managers, who use it for team snapshots, 1:1 prep, coaching flags, plays worked and trends, and who can convert any list in a report into a segment. Admins reporting across teams are served too. The roi-attribution skill handles pipeline, meetings or revenue linked to the activity.

*Access.* The skill states that admins and owners can query any team, whereas managers are denied anything beyond their own teams and sub-teams. A workspace-wide view is built by listing Personas, the objects that represent teams, unfiltered with limit 1000, and passing each id that has a null `parentId`.

*Adoption.* To learn how many reps use Common Room, Claude requests `repsActive` and `repCount` with `groupBy: []`, team by team. No per-rep grouping exists for adoption, so a single rep is isolated with `memberIds`.

*Plays.* Plays are stored as segments. The ten most worked come from `records` by `["segment"]` with `repMetrics: ["recordsActioned"]`, sorted descending with limit 10. The top 3 are then broken out with `records` by `["segment","rep"]` and `segmentIds`. A null segment stands for work done outside any play.

*Dates.* Queries carry `time.timeZone`. Periods such as "last month" use `start` and an exclusive `end`, each with the zone's offset, which may change between the two edges across a daylight-saving shift. Rolling periods use a `range` such as `P7D` or `P30D`. One year is the maximum, and the last full Monday-to-Monday week is the default unless the user asks for something else.